After a novel-editing app adopted Resumable Messages, its refusal handler began logging `null` where it used to find a token for cheaper retries. The beta header `fallback-credit-2026-07-01` is still being sent, so the developer suspects a bug.

This is expected behavior on the Claude Messages API. The missing token belongs to fallback credit, the beta feature that lowers the cost of retrying a refused request on another model. When a request turns on `resumption`, its refusals return `null` in both `fallback_credit_token` and `fallback_has_prefill_claim`, the flag that otherwise signals that a partial answer can be continued. Such a request also can't send `fallback_credit_token`.

The saving is still within reach. For requests that use Resumable Messages, retry on another model with the resumption token, which gives the same credit. The handler's fallback credit branch is useful only for requests that leave `resumption` off.